**Q: Claude Code has a Bash sandbox, so the Stop hook script on my self-hosted runner is contained by it, right?**

A: No. Hooks run outside Claude Code's Bash sandbox. For that reason the current `stop-hook-nudge.sh`, the reference script that prompts Claude to commit and push in self-hosted environments (public beta on Team and Enterprise plans), makes its git calls skip some features that can start a program named in the checkout's git settings:

```sh
git() { command git -c core.fsmonitor= -c core.hooksPath=/dev/null "$@"; }
```

The calls skip some of those features, not all of them. Don't count on the sandbox alone. Isolate sessions by hardening the deployment that your runners operate in.